Four verdicts cover all six subagents in the fictional Tamberwick Home support desk. `merge` joins `orders` with `shipping`, `fold` applies to both `returns` and `account`, `as-tool` means `diagnostics` gets called as a tool, and `keep` leaves `claims` as it is. Put in sequence, these make up the worklist that `examples/support-desk/ANSWER-KEY.md` in the GitHub repository anthropics/single-agent-loop-kit describes as a reasonable one for this example.